Consider an organization that dropped Access Transparency and still wants to verify its history. Its transparency log (beta) remains available through the usual Compliance API endpoints, and re-enabling the feature later resumes the existing log. Contrast that with a request aimed at an organization the key cannot reach, one that does not exist, or one with no log yet. By design, a valid key cannot tell those three apart; each is answered as "no log this key can read", with status `404`.